While working in Claude Code or chatting with Claude, a developer may want to look through the vulnerabilities found in a project, read the details of one, and then have it resolved or reopened. Claude can list and read that user's projects and findings, and it changes a finding's status on request. What makes this possible is the Claude Security connector (MCP), part of Claude Security, which is in beta for Enterprise plans.